New hires at a nonprofit keep asking whom to contact about Claude billing or about adding a teammate. A developer wants the intranet to show those contacts automatically instead of on a wiki page that goes stale.

The `organization_role` field from the Compliance API's List organization users endpoint supplies each person's built-in membership level within the listed organization. Its value is one of `admin`, `billing`, `claude_code_user`, `developer`, `managed`, `membership_admin`, `owner`, `primary_owner`, or `user`. The intranet can list users, then display those whose value is, say, `billing` or `membership_admin`.

The field does not describe custom roles. It is an axis independent of any custom role-based access control (RBAC) role assignments, which List roles returns. A page that should also reflect custom roles needs that second endpoint. Listing users requires `read:compliance_user_data` on the Compliance Access Key.